**Q: Honest question, because I may have this backwards. Text that Claude already wrote is paid for, so when I continue the turn it comes along for free, right?**

It isn't free. Under Resumable Messages (beta, header `resumption-2026-10-08`), a resuming request is one that continues an unfinished turn, and the earlier output that the model sees on that request is billed as input. The incomplete block, meaning the block of content that was still unfinished when the previous request stopped, counts toward `input_tokens`.

The earlier text is not counted toward `output_tokens` a second time. When you estimate a long turn, then, give each resuming request an input cost that covers the earlier output as well as your prompt.